Version 1.0.0 marks the licensing boundary for each platform package in the Claude TypeScript SDK family: earlier releases are MIT, and that release brings the Apache License 2.0. When you update license records for the move to Claude API version `2026-10-21`, check the installed version of every such package separately. The packages are `@anthropic-ai/aws-sdk`, `@anthropic-ai/bedrock-sdk`, `@anthropic-ai/foundry-sdk`, `@anthropic-ai/google-cloud-sdk`, and `@anthropic-ai/vertex-sdk`.